**Our internal OAuth authorization server already has a route on the Claude Enterprise MCP tunnel, and we published split metadata for an earlier server. Is a newly added MCP server good to go?**

Check one thing before the Owner adds the connector. Open the new MCP server's own `/.well-known/oauth-protected-resource` document and read `authorization_servers`. It should list the hostname of the authorization server's tunnel route, and sign-in can fail when it doesn't.

If the hostname is there, continue with the standard custom connector steps in claude.ai, with **Tunnel OAuth configuration** left off. If it is missing, edit that document as step 4 of the "Publish split metadata" procedure shows. The check applies when the authorization server is inside your network or its source-IP allowlist blocks Anthropic.